**Q: My understanding is that I can modify and redistribute the vendored qs code from anthropic-sdk-typescript as long as I keep the notices and don't use the authors' names for promotion. Correct?**

That's right. The BSD 3-Clause License in `src/internal/qs/LICENSE.md` permits redistribution and use in source and binary forms, with or without modification, on three conditions:

1. Source redistributions must retain the copyright notice, the list of conditions and the disclaimer.
2. Binary redistributions must reproduce those same three items in the documentation and/or other materials provided with the distribution.
3. The names of the copyright holder and its contributors may not be used to endorse or promote derived products without specific prior written permission.